**Telling which plugin settings layout you have**

What Organization settings lists tells a Claude Team or Enterprise Owner which layout the organization has. Tabs such as Inventory, Marketplaces, Requests and Policy on one page mean the Plugins & skills layout. Separate pages such as Plugins, Marketplaces, Requests and Policy mean the Library group, where the Plugins page holds the same list as the Inventory tab. A Skills page next to Plugins and Marketplaces pages marks the earlier layout, so expect that pages and controls may not match the other two.